**How to Modernize a Legacy System with Claude**

These steps follow the approach that Anthropic's guide "The AI investment firm" describes for an investment firm's engineering teams.

**Step 1: Have Claude map the system.** The guide's premise is that agents work best on systems they can read. For that reason modernization starts with Claude mapping the legacy system and pulling out the business rules buried in its code.

**Step 2: Choose a path.** Once the map exists, the firm has three options:

- Upgrade the system in place.
- Port it module by module.
- Rebuild it on a modern architecture.

**Step 3: Consider running refactors overnight.** According to the guide, refactors can run overnight as fleets of agents. Each agent in the fleet works in an isolated workspace and has a budget cap.

**Step 4: Compare old and new.** The firm runs the old version and the new version side by side to confirm that their outputs match. This check belongs to every path, so an in-place upgrade gets it just as a full rebuild does.

**Packaged tooling.** A plugin is available for this work: the guide says that Anthropic's code modernization plugin packages these steps. Teams looking for other ready-made plugins can find more in the plugin directory and in two marketplaces, one for financial services and one for knowledge work.